Instances of a templated resource can be readable without showing up in `resources/list`. In v2 of the Model Context Protocol (MCP) TypeScript SDK, a template created with `{ list: undefined }` behaves this way. To have the instances included in the listing, the server author supplies a function returning `{ resources: [...] }` as the `list` callback of the `ResourceTemplate`.

```typescript
// Readable, but absent from resources/list
new ResourceTemplate("example://users/{userId}", { list: undefined })
```